**A conversation about approving work on Claude Fable 5.2**

Dana and Ravi were looking at a release agent built on Claude Fable 5.2, running at `medium` effort.

**Ravi:** It ended the turn again by offering to continue. I planned to type "go."

**Dana:** That ending is a known pattern. On long, multistep tasks, Claude Fable 5.2 sometimes offers to continue, lists what's left, or stops at something ordinary like a timeout, and it happens more at `low` and `medium` effort. Don't send a bare "go," "continue" or thumbs-up, though. Say exactly what you want. If the pending step were a migration, you would write "Yes, run the migration on the staging database."

**Ravi:** I'd rather it offered less often.

**Dana:** Then add a persistence section to the system prompt, like Anthropic's "Finishing work" text, which tells the model not to stop while it owes requested work. Make the change in new conversations, since resuming a stored one after editing `system` can fail the prefix check with a 400 error. With that text the model asks less often, so we keep our own confirmation step for risky or irreversible actions.

**Ravi:** Couldn't the prompt cover it? I drafted a rule requiring approval for anything that reaches other people.

**Dana:** That is too broad. Anthropic tested simulated tasks where nobody was there to approve. One rule listed "sending messages to people outside this conversation" among the steps needing approval, and Claude Fable 5.2 held back about half of its routine requests to colleagues and other teams. Our agent asks other teams routine questions during every release.

**Ravi:** So I name the actions themselves, such as publishing a release or deleting a branch.

**Dana:** Yes, and when it asks about one of those, name the action in your reply too.